An organization worried about overuse in its Claude API workspaces can give each one a cap on spending and a cap on rate. These caps are workspace limits, and no value set for them raises what the organization as a whole is allowed. The default workspace can't get a spend limit on Claude Models on Google Cloud (Anthropic managed) or on Claude Platform on AWS, and configuring rate limits per workspace isn't available on Claude Platform on AWS.